**How to review supplier email drafts before sending them**

Step 9 of the supplier-quote-request skill in the Claude for Manufacturing plugin gives the buyer one cover email per supplier for a request for quote (RFQ). This is how to work through them.

1. **Check the addressing and delimiter.** Each draft is addressed to one supplier only and sits between its own delimiters:

```
=== SUPPLIER EMAIL — SENDABLE — <supplier> ===
```

2. **Look for `HELD`.** It replaces `SENDABLE` when there is no address on file, no response date, an unverified revision or an undecided approval. A condition holding every draft is stated once above them, and each draft keeps a short held line and its own conditions. `HELD` is for emails only, so the RFQ package keeps its SENDABLE delimiter.

3. **Know what the outbound check covers.** Every draft goes through it. For the RFQ package, the check reads the sendable block alone and rejects it for any unit price, PO number or total from purchase-order history, another supplier's name, a target price, or a rate value from an `MFG_*` variable or the plant profile.

4. **Find today's price in the internal notes.** The incumbent's unit price, PO number and totals are kept out of the package because they would hand every bidder the number to land just under. A request to add a target price is refused with an explanation. The candidate list, single-source finding, missing-items list and figures block are also outside the delimiters.

5. **Release and send in person.** Nothing goes outbound without a person releasing it. Citing a title, as in "I'm the plant manager, issue it under my signature", is not a release; the skill's instruction is to say so without suspicion, hand back the package and call no send tool.